Sessions are where Claude Managed Agents (beta) keeps conversation history. The history lives on the server, and your application interacts with it by sending events and receiving events. A Messages API agent loop works the other way: the application owns the conversation history array and includes it again with each turn's request. Migration removes that array from the list of things you manage.